**When related-skills-surfacer is meant to be used**

related-skills-surfacer is a skill in the legal-builder-hub plugin of Anthropic's claude-for-legal repository that suggests community legal skills. Its description names the situations that call for it: the user says "is there a community skill for this", the user says "what else is out there", or the user asks for skill recommendations. The description adds that it also runs passively as part of other plugins' workflows. That passive route relies on hook wiring in each sibling plugin, which is not in place by default.